**Q: How much of our organization admin can we put in the Anthropic Terraform provider? I'd like workspaces, API keys and invites all in code.**

Workspaces fit, but Developer API keys and invites need direct API calls. The provider's organization resources call Anthropic's Admin API and manage these areas:

- Workspaces and their members
- Service accounts and federation rules
- Encryption keys
- OpenTelemetry destinations

In practice that means types such as `anthropic_workspace`, `anthropic_workspace_member`, `anthropic_service_account`, `anthropic_federation_rule`, `anthropic_external_key` and `anthropic_telemetry_destination`.

For the remainder of the Admin API, including Developer API keys, invites and usage reports, call the Admin API directly rather than going through Terraform.